An IT generalist at an architecture studio has a chat assistant that already extracts a topic, start time and length from a designer's message. Now he needs the call that puts the meeting into Zoom.

In the Zoom plugin from Anthropic's knowledge-work-plugins repository, the sample Team Chat bot creates the meeting with a POST to `https://api.zoom.us/v2/users/me/meetings`. The request carries an `Authorization: Bearer` header holding a user access token, and its JSON body has four fields. The value `type: 2` marks a scheduled meeting.

```javascript
const { topic, start_time, duration } = intent.details;

const meeting = await fetch('https://api.zoom.us/v2/users/me/meetings', {
  method: 'POST',
  headers: {
    'Authorization': `Bearer ${userAccessToken}`,
    'Content-Type': 'application/json'
  },
  body: JSON.stringify({
    topic,
    type: 2, // Scheduled meeting
    start_time,
    duration
  })
});

const meetingData = await meeting.json();
```

The `topic`, `start_time` and `duration` values come from the details in the LLM's response.